When an admin wants Claude usage and cost for particular groups instead of the whole organization, the SCIM groups that the organization already has can serve as the filter. Anthropic included this filtering among the analytics and cost controls that it announced for Enterprise accounts, and it applies to the Claude Enterprise analytics dashboard, where output and cost are shown together.